An `Insight` block is the short explanation that Claude adds in Claude Code's Explanatory output style. It is headed `★ Insight` and carries two or three points about your codebase or the code Claude wrote. This example followed the addition of an API endpoint:

```text
★ Insight ─────────────────────────────────────
- Every route in this repo goes through the withAuth wrapper, so the new endpoint gets session checks without its own middleware.
- Rate limits are set per route in limits.ts, which is why this change adds an entry there rather than a global default.
─────────────────────────────────────────────────
```